**Q: Before I alter a table, I want to see what depends on it. I believe the lineage skill in DataHub Skills covers impact analysis as well as tracing where data came from. Is that right?**

That's right. The `datahub-lineage` skill in the DataHub Skills plugin, listed in the Claude marketplace, names impact analysis among its uses. Its listing says to use the skill when someone wants to explore lineage, trace data dependencies, perform impact analysis, find root causes, map data pipelines, or understand how data flows between systems. Checking what depends on a table ahead of a change fits the dependency tracing and impact analysis uses.